An agent working with Anthropic's Verifiable React workshop sample (anthropics/cwc-workshops) can list every unit × fixture × verifier by calling `__verify.manifest()`. It gets the structured result for whatever is mounted from `__verify.current()`, and it runs the full matrix and receives results with `await __verify.runAll()`. A person opening the `/verify` dashboard sees this data rendered for humans, which means that both parties look at the same truth. The three calls belong to a structured, versioned API for machine consumers, exposed as `window.__verify`.